On a 1M-context model, Claude Code may tell you that you are past a 200k-token mark while your requests keep going through. The `/context` output in that case reads `Context is 94k tokens past the 200k-token compaction window — run /compact to reduce usage.` rather than reporting an exceeded context limit. Requests can still work because the boundary you crossed may lie below the model's full context window. That boundary is called a compaction window.